A strategy consultant sizing up an acquisition target has a bare list of company names connected to it and cannot tell who buys from it, who sells to it and who competes with it.

Key Business Relationships, part of the Investment Banking / M&A tear sheet in S&P Global's tear-sheet skill (GitHub repository anthropics/financial-services), is built to avoid that. It draws on S&P Capital IQ relationship data in four groups: Customers (top 3-5 named clients), Suppliers (key vendors and technology providers), Partners (strategic alliances, distribution, JVs) and Competitors. Each entry gives the relationship type and a parenthetical descriptor of its nature, as in the skill's example "AWS — cloud infrastructure (primary hosting provider)", because a name without context isn't useful. The skill's reference calls this material strategically valuable and says most competing tear sheets lack it.